**An agent that needs a way to take notes**

Noor is configuring a fitness-class booking agent. She has prepared storage for each member's favorite instructors and time slots, and she has reached the empty tools list, unsure what the agent needs in order to open and edit its notes.

In Claude Managed Agents (public beta), that storage is a memory store, which appears as a directory at `/mnt/memory/{store-name}` when attached to a session. Claude reads and writes it with file tools. Those tools are included in the built-in agent toolset, so Noor gives the agent that toolset through the Anthropic Python SDK:

```python
from anthropic import Anthropic

client = Anthropic()
agent = client.beta.agents.create(
    name="Class Booker",
    model="claude-sonnet-4-6",
    system="Help members pick classes and remember their preferences.",
    tools=[
        {
            "type": "agent_toolset_20260401",
            "default_config": {
                "enabled": True,
                "permission_policy": {"type": "always_allow"},
            },
        }
    ],
)
```

The `default_config` sets `enabled` to `True` and uses the `always_allow` permission policy.